During code review, Sam argues that the login token for their embedded dashboard can last a week, since the tool that issues it is hidden from the model.

The setting Sam means is `_meta.ui.visibility` on an MCP App tool. Setting it to `["app"]` tells clients not to offer the tool to the model. It must not be relied on to keep a sign-in token secret, in any client. A client can still let the model call the tool, and the token can then enter the conversation. Anyone who picks it up there can exchange it for a session until it expires.

The team should keep `["app"]` on the tool, and have the tool return a short-lived, single-use token. If their sign-in pages can be framed, a form inside the frame means no token passes through a tool.